**Q: I removed the bundle from our team's Slack channel, so I expected Claude to lose all its access there. It still seems to have some. Did the removal fail?**

The removal can succeed and still leave access in place. In Claude Tag, taking a bundle off a channel removes only that channel's additions. A channel also inherits bundles from two wider levels: its workspace, and the **Slack** scope that covers every connected workspace and channel. Bundles at those levels still apply in the channel afterward.

Check the workspace's page and the **Slack** page on the **Channels** tab at `claude.ai/admin-settings/claude-tag` to see what is inherited. Also test in a new top-level thread, since a change to where a bundle applies takes full effect only in new threads.